# Troubleshooting: a Console Admin API key can't list Safety Cases

This entry covers the beta Safety Cases API, part of the Compliance API, on Claude Platform. A Safety Case is an item Anthropic sends your organization to investigate and answer. The symptom is an error status when you list cases at `/v1/compliance/review/cases` with a Console Admin API key.

**The first attempt returns 401, 403, or 404.** The key can't list Safety Cases. Start by confirming that the complete key went out with the request. If it did, create another Console Admin API key and repeat the call. A fresh key can fix the problem because access is granted at creation time: only keys made while the API is available to the organization have it, and an older key never acquires it.

**The replacement key returns 403 or 404.** The Safety Cases API isn't available to your organization.

**The key belongs to a test organization.** Keys from a test organization don't get access.

**A key that used to work returns 403 after your organization joined a parent organization.** Keys created before the join lose their access. Create another Console Admin API key. Expect the new one to see only its own organization's Safety Cases, because having a parent organization doesn't widen its reach.

Before retrying in any of these situations, check that the request includes the `anthropic-version` header, which belongs on every call. After replacing a key, delete the Console Admin API keys you no longer need.